**How do I turn a Python function into a tool for Claude?**

*I'm new to the Anthropic Python SDK. I have a small function and want Claude to be able to use it. Where do I start?*

Import `beta_tool` from `anthropic` and put the `@beta_tool` decorator on the function. It works on any Python function. This example has typed arguments and a docstring, which the decorator reads to describe the tool:

```python
from anthropic import beta_tool

@beta_tool
def sum(left: int, right: int) -> str:
    """Adds two integers together.
    Args:
        left (int): The first integer to add.
        right (int): The second integer to add.
    Returns:
        int: The sum of left and right integers.
    """

    return str(left + right)
```

The async client needs two changes: replace `@beta_tool` with `@beta_async_tool`, and define the function with `async def` instead of `def`.